Any model from 4.6 onward accepts `adaptive`, the default thinking mode in Claude Commerce Agents. The alternative, `between_tools`, is narrower: a model accepts it only if its documentation says so. The chosen value is the `thinking_mode`, and it applies, at the effort given by the role config's `thinking_effort`, to each call on `model` and to the merchant agent's analysis delegate running on `analysis_model`.